**How to rename a Claude API key with curl**

Renaming an organization's API key takes one call to the Claude API's Update API Key endpoint, which is in beta: `POST /v1/organizations/api_keys/{api_key_id}`.

1. **Set the ID of the key to rename.** The path parameter `api_key_id` is a string with the key's ID.

```bash
API_KEY_ID=apikey_01BcDeFgHjKmNpQrStUvWxYz
```

2. **Start from the basic request.** It authenticates with an `Authorization: Bearer` header and posts a JSON body, empty here:

```bash
curl https://api.anthropic.com/v1/organizations/api_keys/$API_KEY_ID \
    -H 'Content-Type: application/json' \
    -H 'anthropic-version: 2026-10-21' \
    -H "Authorization: Bearer $ANTHROPIC_API_KEY" \
    -d '{}'
```

The two shell variables play different roles. `$API_KEY_ID` names the key being updated, and `$ANTHROPIC_API_KEY` is the credential that authenticates the call.

3. **Choose the new name.** The `name` body parameter is a string with a minimum length of 1 character and a maximum of 500, so an empty string is too short.

4. **Put the name in the body and send it.**

```bash
curl https://api.anthropic.com/v1/organizations/api_keys/$API_KEY_ID \
    -H 'Content-Type: application/json' \
    -H 'anthropic-version: 2026-10-21' \
    -H "Authorization: Bearer $ANTHROPIC_API_KEY" \
    -d '{"name": "Staging chatbot key"}'
```

5. **Decide whether to keep the version header.** `anthropic-version` is an optional string header on this endpoint. The commands above send the value `2026-10-21`.

A rename needs nothing else in the body, because the endpoint's other parameter, `status`, is optional. After a 200 response, check the `name` field of the returned object.